Backend developer Anil has put a page of API notes inside his skill's folder, but the main directions never say the page exists or when it matters. A skill for Claude can carry such extra files, called bundled resources, in folders like `references/` beside the main `SKILL.md` file.

Anthropic's "The Complete Guide to Building Skills for Claude" advises referencing bundled resources clearly in the instructions, and it gives this sample:

```markdown
Before writing queries, consult `references/api-patterns.md` for:
- Rate limiting guidance
- Pagination patterns
- Error codes and handling
```

The pointer answers three questions. It names the file, `references/api-patterns.md`. It says when to consult it, which is before writing queries. It lists what the file contains: rate limiting guidance, pagination patterns, and error codes and handling. Anil writes a pointer of the same shape for his notes.